**`server/discover` in the Model Context Protocol**

`server/discover` is a method defined in version 2026-07-28 of the Model Context Protocol (MCP) specification. The client sends it, and the server answers. Through this request the client asks the server to advertise three kinds of information: the protocol versions it supports, its capabilities, and other metadata about itself. In the schema, the request message has the type `DiscoverRequest`, and the data the server returns has the type `DiscoverResult`.